A gym owner can't sign in to his booking software, and he writes to support saying so. Marcus, the agent who picks up the ticket, sees a login complaint and considers filing it under Account. A closer look shows that a software bug is what blocks the sign-in.

For a case like this, the best practices in the `/ticket-triage` skill of Anthropic's customer-support plugin say to categorize by root cause, not just by the symptom the customer describes. The symptom is what the gym owner sees, a failed login. The root cause is the defect behind it. The skill's category tips address the same example directly: if a customer can't log in due to a bug, the category is Bug and not Account, because "root cause drives the category". Marcus therefore files the ticket as Bug.